**Q: Chasing brevity in my Agent Skill, I dropped the package name and install step for reading PDFs in Python. Did I trim too far?**

Yes. Conciseness matters in a Skill, but dependencies should be explicit, never assumed to be installed. "Use the pdf library to process the file" is the pattern to avoid. The better version names the package, gives the install command and shows usage:

````markdown
Install required package: `pip install pypdf`

Then use it:
```python
from pypdf import PdfReader
reader = PdfReader("file.pdf")
```
````

Where the Skill runs matters too. On claude.ai, the code execution environment can install packages from npm and PyPI. On the Claude API it has no network access and no runtime package installation, so verify that the package is already available there.